**Q: I've written plain MCP servers before. What does a server have to do differently to be an MCP App server?**

It needs to do two things, because MCP Apps combine two MCP primitives, tools and resources:

1. Register a tool that includes the `_meta.ui.resourceUri` field, which holds the URI of the app's UI resource.
2. Register a resource handler that serves the bundled HTML.

In TypeScript, `@modelcontextprotocol/ext-apps/server` has a helper for each job. `registerAppTool` registers the tool with its UI metadata, and `registerAppResource` serves the HTML when the host requests it. Both use the same URI, for example:

```typescript
const resourceUri = "ui://get-time/mcp-app.html";
```

The tool's definition carries it as `_meta: { ui: { resourceUri } }`.